**How to give Claude MCP tools in C# through `IChatClient`**

`IChatClient` is an interface from the `Microsoft.Extensions.AI.Abstractions` library, and the Anthropic C# SDK ships an implementation of it. As a result, `AnthropicClient`, and also `Anthropic.Services.IBetaService`, can be used with other libraries built around those abstractions. The MCP C# SDK (`ModelContextProtocol`) is one such library: its tools work directly with an `AnthropicClient` exposed as an `IChatClient`.

1. Create the `AnthropicClient`. With no arguments it reads `ANTHROPIC_API_KEY`, `ANTHROPIC_AUTH_TOKEN` and `ANTHROPIC_BASE_URL` from the environment.
2. Call `AsIChatClient` with a model ID, here `claude-opus-5-6`, then chain `AsBuilder()`, `UseFunctionInvocation()` and `Build()` to get a chat client with function invocation.
3. Connect to an MCP server using `McpClient.CreateAsync` and an `HttpClientTransport` that names the endpoint.
4. Put the result of `ListToolsAsync()` into `ChatOptions.Tools`.
5. Pass the prompt and the options to `GetResponseAsync`.

```csharp
using Anthropic;
using Microsoft.Extensions.AI;
using ModelContextProtocol.Client;

AnthropicClient client = new();

IChatClient chatClient = client.AsIChatClient("claude-opus-5-6")
    .AsBuilder()
    .UseFunctionInvocation()
    .Build();

McpClient learningServer = await McpClient.CreateAsync(
    new HttpClientTransport(new() { Endpoint = new("https://learn.microsoft.com/api/mcp") }));

ChatOptions options = new() { Tools = [.. await learningServer.ListToolsAsync()] };

Console.WriteLine(await chatClient.GetResponseAsync("Tell me about IChatClient", options));
```

The three `using` lines match the three libraries involved: `Anthropic` for the client, `Microsoft.Extensions.AI` for the chat abstractions, and `ModelContextProtocol.Client` for `McpClient`.